`external` and `internal` under `items.inference_data_privacy.transcripts_storage` describe what happens to copies of a Workspace's transcripts and cases in the Anthropic Terraform provider's `anthropic_beta_workspaces` data source. Cases are Anthropic's safety findings about those transcripts. With `external`, the copies are sent to the External Storage that `external_storage_id` names. With `internal`, there is no External Storage, so no copies are made.